**What happens to shared Claude artifacts when an employee leaves?**

A creator's departure doesn't end sharing: Claude artifacts they shared with the organization remain shared. Whether those artifacts keep appearing on Explore depends on the plan. Team plans keep every one that was already showing. Enterprise plans keep one only in three cases, namely when it's featured, when an owner added it, or when someone enabled "Show on Explore." Removal is up to an owner or Admin.